**A Claude Tag channel that looks configured but is reported as having no stored settings**

Suppose a read through the Claude Tag API (beta, Claude Enterprise only) returns a reply mode that someone picked in Slack. Or suppose the channel is a code channel, meaning it was started from another channel, and has a starting model. Neither value is treated as a stored setting when the Activity Feed marks whether a channel had settings or an attached Bundle before your request. A setting change there can therefore still record `ccr_agent_updated` with the name `is_virtual` in `updated_fields`.